**Q: If I add the Summ connector from the Claude marketplace, the assistant can get at my Summ account directly, right? I won't have to click through everything myself?**

That's right. The Summ connector gives your AI assistant direct access to your Summ account. Summ is a service that produces crypto tax reports from exchange, wallet and blockchain history, and the connector's listing says you can work through that data "by asking rather than clicking." It names three broad jobs you can do in plain language: reviewing crypto transactions, resolving reconciliation issues and checking tax reports. You connect the account first, then put your requests to the assistant.